# Worked example: reading containment on NCR-2026-0418

The nonconformance report (NCR) contract, version 4, in the claude-for-manufacturing plugin includes a sample report, NCR-2026-0418, found at `2026-09-07T13:40:00-04:00`. Containment is the list of where suspect parts physically are, and its first two entries are these:

```yaml
containment:
  - { location: at_customer, qty: 120, uom: each, checked: true, action: "Notify Example Aerospace; request quarantine of PO-4471 receipt.", urgency: immediate, owner: null, customer: "Example Aerospace", source_ref: "netsuite:shipment/SH-30211" }
  - { location: in_transit, qty: 60, uom: each, checked: true, action: "Intercept shipment SH-30244 at carrier.", urgency: immediate, owner: null, customer: "Example Aerospace", source_ref: "netsuite:shipment/SH-30244" }
```

Both entries carry the required `location`, `qty`, `uom`, `checked`, `action`, `urgency` and `source_ref`. Each uses `immediate`, one of three urgency values alongside `same_day` and `routine`. `owner` appears as null because the field is required but left blank for assignment. `customer` is required for customer locations, and a second customer would need an entry of its own. Besides `at_customer` and `in_transit`, the location values are `wip_at_machine`, `finished_goods` and `installed_at_customer`.

The first entry puts 120 parts at a customer, which meets the condition for `escape_occurred` to be true. That makes `affected_customers` and `escape_detected_at` required. The latter records when containment first placed parts at or past a customer, so it is not defined by the `found_at` time of the defect. It also opens the escape-to-RFQ (request for quote) window in Chain 5, which runs from supplier escape to alternate source.

`notification_drafted` becomes required as well, as it would if only `escape_possible` were true. `notification_deadline` records the contractual clock, often 24–48 hours. The contract chains the draft directly off containment so that no one must remember it separately under time pressure, and it ranks a missed window as a bigger problem than the defect.